**A short glossary for receiving Claude Managed Agents events in Rust**

The terms below come up when a Rust program follows a Managed Agents session with Anthropic's SDK. Every method named here is beta: it sits under `client.beta()` and sends the beta header without your help. Among the clients for cloud platforms, `platforms::aws` and `platforms::google_cloud` are the only ones that include these methods.

*Event stream.* The server-sent events (SSE) connection returned by `events.stream(&session.id)`, where `events` is the value of `client.beta().sessions().events()`. It carries what happens after the moment it was opened and nothing from before.

*Event history.* The record of a session's events, read with `events.list(&session.id).auto_pager()` on the same `events` value.

*Lossless stream reconnect.* The recovery pattern for a stream that drops while a turn is still running. The client opens a fresh stream first, then reads the history to pick up what it missed. Both calls are needed, since the new stream does not replay the gap.

*Handled event ID.* The key for deduplication during that catch-up. The history also holds events that the client processed before the drop, so each event whose ID is already marked as handled is passed over.

*Raw request body.* The body of a webhook delivery exactly as the request brought it. This is the first argument of the verification call:

```rust
let event = client.beta().webhooks().verify(&body, &headers)?;
```

*Verification.* The two checks which that call makes on a delivery, one on the signature and one on the timestamp.

*Parsed event.* The value that verification returns once both checks pass. It is the output of `verify` and never its input.